**I maintain a Java client for Claude Managed Agents. Our alerting looks at `stopReason` to spot refusals and failed turns. Which other signals matter for async tools sessions?**

Add two. On idle events, read `stopDetails` alongside `stopReason`, and also handle `session.error` events from the stream. In a session with async tools (beta), `stopReason` shouldn't be your only input for detecting a refusal or a failed turn.

The names vary by SDK: the base forms are `stop_reason` and `stop_details`, Java and PHP use `stopReason` and `stopDetails`, and C# and Go use `StopReason` and `StopDetails`. Note too that the agent can stop while the scripts it wrote to make tool calls stay open, and those scripts can keep the session `running`.